**Checking that Docker is up before a local run**

Running `docker ps` is the suggested way to confirm that Docker is running. The check matters because Docker has to be running before `act`, the tool from nektos/act involved in testing GitHub Actions locally, is used. This advice is given to contributors to Claude Code Base Action in `base-action/CONTRIBUTING.md`, part of the anthropics/claude-code-action repository. That action lets GitHub Actions workflows run Claude Code.